"It works when I type `claude` myself, but not when the worker starts," Aisha told her teammate. She had exported her key in her own terminal, and the Claude Code worker, launched from a different environment, failed with `Could not resolve authentication method`.

Claude Code prints that error when a session reaches the API client with no credential. A variable that exists only in Aisha's interactive shell doesn't help the worker. She needs to confirm that one of these is set in the environment that launches the worker:

- `ANTHROPIC_API_KEY`
- `CLAUDE_CODE_OAUTH_TOKEN`
- her cloud provider credentials

To check the result, she opens an interactive Claude Code session in that same environment and runs `/status`, which shows which credential source resolves there.